**Putting domain expertise into an MCP server**

The author of an MCP server knows the domain that server covers, and that expertise can be passed to users as ready-made instructions for Claude. Good candidates pass two tests: the task is central to what the server is for, and the instructions give users value that would be hard to obtain alone. Instructions that meet both belong in the server's prompts, the templates clients use instead of writing their own.